**My Claude Managed Agents agent is synced with `ant apply`. For a quick fix, can I just hit the update endpoint directly?**

Avoid that. For an agent managed with `ant apply`, the CLI command that syncs an agent from a version-controlled file, the way to change it is to edit the file and re-run the command:

```
ant apply
```

An update made outside the files, such as a direct call to `POST /v1/agents/{id}`, makes the next `ant apply` refuse to run. A quick fix through the API would therefore block your next sync.

`POST /v1/agents/{id}` is the normal way to change an agent's behavior in Managed Agents (beta), but it suits agents that `ant apply` does not manage. For a file-managed agent, even small changes go through the file.